Mid-month, an accounts payable clerk named Yusuf learns that a contractor is owed money before the usual pay run. Another invoice needs correcting, his manager wants to see the corrections already made, and a worker has asked whether she can be paid early.

The Deel plugin for Claude includes payment and adjustment tools for this kind of afternoon:

```
add_off_cycle_payment_for_contract
create_invoice_adjustment
get_adjustments
get_advance_eligibility_check
```

`add_off_cycle_payment_for_contract` is the tool for a payment outside the regular cycle. `create_invoice_adjustment` creates an adjustment to an invoice, while `get_adjustments` retrieves adjustments. The question about early pay corresponds to `get_advance_eligibility_check`. Because the plugin connects Claude to the company's Deel account, and Deel's listing in the Claude marketplace describes tracking payments in natural language, Yusuf can state each request as an ordinary sentence after adding the plugin.